**I've heard that Qodo's rule lookup can start by itself in Claude Code, without me typing a command. True?**

True. The Qodo plugin's qodo-get-rules skill triggers automatically during code generation and refactoring. You can also call it yourself, and Qodo's instructions for the plugin are to run it before starting a coding task so that the relevant coding standards are loaded:

```
/qodo-get-rules
```

The skill finds those standards by semantic search against Qodo's rules database. It returns them ranked by relevance, with a severity level of error, warning, or recommendation.